**Design note: when the host platform or gateway sets Claude Code's reporting defaults**

Claude Code normally picks its reporting defaults from the model provider. On Google Cloud's Agent Platform, Amazon Bedrock, Microsoft Foundry and Claude Platform on AWS, usage metrics, error reports and `/feedback` reports are off by default, while session quality surveys and the WebFetch domain safety check run. Two arrangements alter that baseline, and they differ in how much control remains with the user.

**Host-managed provider.** A host platform can set the environment variable `CLAUDE_CODE_PROVIDER_MANAGED_BY_HOST`. On the four providers above, this flips one default: metrics become on. The standard opt-out still works, so a user can stop them:

```bash
export DISABLE_TELEMETRY=1
```

That opt-out also disables feature-flag evaluation, which can make Remote Control unavailable. Error reporting and `/feedback` reports are untouched by the host variable and remain off by default on those providers.

**Claude apps gateway.** In a session signed in through the Claude apps gateway, usage analytics, error reporting and survey ratings to Anthropic are disabled by the gateway credential. This is a property of the credential, and no setting re-enables them.

| Arrangement | Metrics or usage analytics | Error reporting | Can the metrics state be changed? |
| - | - | - | - |
| One of the four providers, host variable set | On by default | Off by default | Yes, with `DISABLE_TELEMETRY` |
| Signed-in Claude apps gateway session | Disabled | Disabled | No setting re-enables it |